**Advisor tool for teams on Claude Sonnet**

The advisor tool, in beta on the Claude API, suits developers who currently run a Sonnet model, such as `claude-sonnet-5`, on complex tasks. Sonnet stays on as the executor, the model that performs the task, and a higher-tier model joins as the advisor that gives strategic guidance. An Opus advisor, for example `claude-opus-5-6`, keeps total cost similar or lower. Claude Fable 5.2 as the advisor maximizes the quality lift. Outcomes depend on the task and need evaluating on the real workload.